After moving a self-hosted Agent Proxy behind a load balancer that handles TLS, Marek, a Kubernetes operator, finds that the pod no longer comes up. He added `SELF_HOSTED_AGENT_PROXY_TLS_TERMINATED_IN_FRONT=true` and left everything else in the pod spec as it was.

The leftover lines are the cause. Behind a TLS terminator, the component in front that ends the encrypted connection, the Agent Proxy holds no listener certificate or private key of its own. It refuses to start while these two variables are still set:

* `SELF_HOSTED_AGENT_PROXY_TLS_CERT_FILE`
* `SELF_HOSTED_AGENT_PROXY_TLS_KEY_FILE`

Marek removes both from the pod spec's `env` field, rolls out the changed spec, and waits for the rollout. An administrator running the proxy on a VM would leave the same two variables out of the service unit.